During periods of high API demand, or once service capacity is reached, the Claude API may be unable to accept a request for the moment. Since the condition is temporary, the appropriate reaction is to retry with exponential backoff, spacing attempts progressively further apart. The response that identifies this situation is 529 Overloaded, whose error type is `overloaded_error`.